**The default workspace and `org:billing_attribution`: no undo**

The default workspace and the deprecated scope `org:billing_attribution` each carry an irreversible action in a Linked billing app (Claude Platform, beta). Archiving the default workspace revokes every OAuth token that runs in it, so don't archive it once a customer is linked. Removing `org:billing_attribution` from the **Permissions** tab, where some apps list it, also can't be reversed.